Two tickets reach the operations desk of an online furniture retailer on the same day. One says that a token for the private link between Claude and the inventory servers may have leaked. The other asks to shut down an old host while a newer cluster keeps that link working. A developer plans to handle both with the standard teardown steps.

The standard removal procedure for an MCP tunnel in Claude Enterprise fits neither ticket. When a compromise is suspected, the procedure for responding to a compromised MCP tunnel applies instead. When another cluster or host will keep serving the tunnel, the right procedure is the one for removing one cluster or host.

The second case is easy to get wrong. Standard removal includes archiving the tunnel, which is permanent and disconnects the tunnel's clusters and hosts, so the newer cluster would be cut off too.